Yardi Deal Manager is a plugin listed in the Claude marketplace. Its stated job is to surface commercial leasing pipeline insights, which it does by connecting a user's Yardi Deal Manager data to Claude. Once that connection is in place, the user can interact with the data conversationally, putting questions to Claude in ordinary language.